**Claude Code's `/context` says "Context exceeds the 200k-token limit" and tells me to run /compact or /clear. I assume I have to pick one before I can keep working?**

Not if auto-compact is on, which is the default. Auto-compact is the Claude Code feature that summarizes earlier turns for you when the conversation gets too big, so after a `Context exceeds` warning you can simply send your next message without running either command.

If that message still fails with `Prompt is too long`, use the recovery steps for that error, such as running `/compact` or `/clear` yourself, checking `/context` for what fills the window, or disabling unused MCP servers with `/mcp disable <name>`. With auto-compact off, you do need to run one of the two commands.